**Q: I've already wired up team agent assignment in the Zoom Contact Center API. I assume supervisors work the same way?**

They do. The endpoint inventory in the Zoom plugin of Anthropic's knowledge-work-plugins repository shows the same three methods on both team paths, with GET to list, POST to assign and DELETE to unassign:

```
GET    /contact_center/teams/{teamId}/agents       (listTeamAgents)
POST   /contact_center/teams/{teamId}/agents       (assignTeamAgents)
DELETE /contact_center/teams/{teamId}/agents       (unassignTeamAgents)
GET    /contact_center/teams/{teamId}/supervisors  (listTeamSupervisors)
POST   /contact_center/teams/{teamId}/supervisors  (assignTeamSupervisors)
DELETE /contact_center/teams/{teamId}/supervisors  (unassignTeamSupervisors)
```

The names in parentheses are operation IDs. Scopes are defined per operation, so confirm the supervisor scopes on the Zoom API Hub operation pages.